A real-time search sidebar is the next build that William Bondurant, CTO of RAINN (the Rape, Abuse & Incest National Network), said he wants. It would serve support specialists, the trained professionals who staff RAINN's hotline, and is modeled on how the Claude plugin appears in Excel, Word or PowerPoint. A specialist would ask a question, and the sidebar would answer from RAINN's own information database. It would store nothing, and Claude would never read the survivor's side of the conversation.